**Default settings** is one of the choices under **Deploy** on a Claude model card in the new Microsoft Foundry portal. For models available in both hosting options, it automatically configures the deployment as Hosted on Azure, where an Anthropic-operated service runs inference on Azure infrastructure. To pick the hosting option yourself, select **Custom settings** instead, expand **Model version settings**, open the **Model version** dropdown, and select the version labeled with the option you want.